# Redirect URIs in Claude's OAuth flow for remote MCP servers

When someone connects a remote MCP server to Claude with OAuth, the authorization server finishes sign-in by sending the user back to a redirect URI, also called a callback URL. Claude doesn't send one value everywhere. The URI depends on which Claude surface the person connects from, and an authorization server must accept both kinds described here.

**Hosted apps.** claude.ai on the web, Claude Desktop, Claude mobile, and Cowork share one fixed address. Register it exactly as written:

```text
https://claude.ai/api/mcp/auth_callback
```

**Claude Code.** As a native client, Claude Code uses a loopback redirect as defined in RFC 8252: the user is sent back to an address on their own machine. The port is ephemeral and varies per session, so one sign-in might use:

```text
http://localhost:3118/callback
```

and the next session a different port. The authorization server therefore has to accept the loopback redirect on any port.

Claude Code publishes its redirect URIs in its Client ID Metadata Document at `https://claude.ai/oauth/claude-code-client-metadata`. It declares two, neither with a port:

```text
http://localhost/callback
http://127.0.0.1/callback
```

Match an incoming redirect against both while ignoring the port component. The RFC treats the two forms differently. Section 7.3 of RFC 8252 requires port-agnostic matching for the IP-literal form, `127.0.0.1`, while section 8.3 discourages `localhost`. An authorization server that relaxes the port only for the IP literal satisfies section 7.3 but doesn't meet Claude Code's needs. The same port-agnostic rule has to apply to `localhost` as well.